The 1-hour cache in Claude prompt caching, enabled with `"ttl": "1h"` in `cache_control`, is a good choice in two cases tied to speed and capacity. The first is when latency is important and follow-up prompts might be sent after more than 5 minutes have passed. The second is when a developer wants better rate limit utilization, since cache hits are not deducted against the rate limit.